**Q: With Sprouts Data Intelligence I can look for individual people as well as companies, right? And narrow by things like their role or where they are?**

Yes, both are covered. Sprouts Data Intelligence, listed in the Claude marketplace, searches Sprouts.ai's business-to-business (B2B) prospect database for contacts and for companies. The listing names four criteria outright: job title, industry, location and company size. It ends that list with "and more", so those four are not presented as the complete set. Because queries are written in natural language, the criteria go into an ordinary request, such as asking for contacts with a particular job title or for companies in a given industry.